**Q: If I ask Claude for a whole volunteer management system, do I just get one long block of advice?**

No. In Claude Academy's volunteer management example, Claude creates four core deliverables for a tutoring nonprofit. The first is a document of role descriptions for the program's four volunteer positions. The second is a complete onboarding guide, which takes a volunteer from initial inquiry to first assignment. A communication template library of ready-to-use emails and messages is the third. The fourth is a volunteer tracking system built as an Excel workbook. These match the four items that the nonprofit's prompt requested, and together they form a volunteer program infrastructure intended to scale as the program grows.